A brand strategist opens a new chat with Claude several times a week, and each time she pastes in a homemade summary of earlier decisions and re-attaches the same files. Projects in Claude remove that ritual. A Project keeps context, including uploaded files, previous work and ongoing decisions, across all conversations within it, through Project Knowledge and Memory. Instead of a series of isolated chats, she gets something that works like a persistent workspace. She uploads her files to a Project and holds her conversations inside it, and the context carries from one conversation in that Project to the next without her pasted recap.